Brave (AppleScript) is an extension listed in the Claude marketplace on claude.com. It lets Claude control the tabs, windows and navigation of Brave Browser. According to its listing, the extension allows Claude to interact with the browser in four ways: managing tabs, navigating, reading the content of pages, and automating the browser.